**Adding one more parameter to a C# tool**

Giving a C# tool a new argument means editing its schema by hand when following Anthropic's pattern for the beta tool runner, the Claude SDK helper that runs tools on Claude's request. Add a dictionary entry built with `JsonSerializer.SerializeToElement`, and list the name in `Required` if it is mandatory:

```csharp
Properties = new Dictionary<string, JsonElement>
{
    ["location"] = JsonSerializer.SerializeToElement(new { type = "string" }),
},
Required = ["location"],
```

Both members belong to `InputSchema`, which sits beside `Name` and `Description` in the `BetaTool` assigned to a `BetaRunnableTool`'s `Definition`.